**`./workshop breakout <name>`**

`./workshop breakout <name>` is the command that runs a breakout, an agent-building exercise in Anthropic's Agent SDK workshop (`anthropics/agent-sdk-workshop`):

```
./workshop breakout <name>
```

It forms the second half of the working loop. First you edit the breakout's `config.py`, which holds the component picks and the system prompt, and then you run the command. Those two steps are the whole loop.